A rate limit group that doesn't appear when you list a Claude workspace's limits with the Rate Limits API has no workspace override and follows the organization's limit, because the default response contains overrides alone. There are two ways to see the inherited numbers: query the organization endpoint, or add `include_inherited=true` to the workspace request. If the group is still absent after adding that parameter, only two explanations remain. Either the organization has no limit set for the group, or the group doesn't apply to that workspace.